A museum-kiosk vendor's agent quits halfway through setup jobs without any error. The trouble began when an engineer let Claude edit configuration files as well as click around the desktop, and each failed transcript ends on an unanswered file-edit request.

The Python agent loop was adapted from the sample for Claude's computer use tool, whose `tools` array declares only `{"type": "computer_toolset_20260801"}`. It decides it is finished here:

```python
tool_results = process_tool_calls(response)
if not tool_results:
    return messages  # No more tool use; task complete
```

The `process_tool_calls` helper answers only computer use member calls, the blocks carrying `"toolset_name": "computer"`. A turn containing only a text editor call yields no results, and the loop treats a turn with no answered calls as complete.

Once other tools such as the text editor or bash are declared, their `tool_use` blocks must be dispatched in the same pass, so that every block gets a `tool_result` in the next `user` message.